After copying a demo finance assistant into her company's own repository, a backend engineer finds a generated file and wonders whether it belongs in version control. The file is `claude-lock.json`, from the CopilotKit finance assistant quickstart. When `ant apply` creates the Claude Managed Agent and its environment, it records their IDs and the agent's version in that file. The server reads it at boot.

Whether to commit it depends on whose project it is. The anthropics/claude-quickstarts repository ignores `claude-lock.json`, because every reader creates their own resources. For a project of one's own, the README says to commit it. Since the engineer's copy is now her company's own project, she should commit the lockfile.